Figures such as 33.4% for business process and operations are shares of sampled sessions and cannot be read as absolute volumes. The reason lies in the sampling method, which took at most a fixed number of sessions each hour instead of a set percentage of traffic. Anthropic used this rate-capped approach for the May 2026 data reported in "How people are using Claude Cowork."